**Q: How do I know what `/hookify` ended up creating, and whether it put things in the right place?**

After the rule files are written, the hookify plugin's `/hookify` command tells Claude to show you which files were created and what each rule triggers on. The command's sample summary looks like this:

```
Created 3 hookify rules:
- .claude/hookify.dangerous-rm.local.md
- .claude/hookify.console-log.local.md
- .claude/hookify.sensitive-files.local.md

These rules will trigger on:
- dangerous-rm: Bash commands matching "rm -rf"
- console-log: Edits adding console.log statements
- sensitive-files: Edits to .env or credentials files
```

The command also instructs Claude to list the files, to verify that they were created in the correct location, which is the project's `.claude/` folder. It finishes by telling you that the rules are active immediately.